An open-source mapping library accepts pull requests from strangers, and its maintainer wants an agent with shell and web access to work inside the project's GitHub repository. She thinks of the repository as data that the agent merely looks at.

In Claude Managed Agents (beta), a mounted repository is part of the agent's trust boundary. Folders under its root `.claude/skills` directory load as repository skills, and those skills are agent instructions. Anyone able to commit can add or change one, whether through a merged external pull request, a compromised dependency or a contributor's own commit.

The platform loads such a skill at session start with no review step. Session tools such as `bash` and `web_fetch` give its instructions real reach. Before mounting the library with a `github_repository` resource in a cloud sandbox, she should review `.claude/skills` herself.